**Q: I finished all seven Deal Desk TODOs and would love the agent to re-check the portfolio every day on its own. Is there a suggested way? And can I make the grading tougher?**

The Deal Desk starter README, from Anthropic's Claude Managed Agents workshop, covers both as stretch ideas. For recurring runs it suggests scheduled deployments: call `client.beta.deployments.create()` with a cron schedule, and the agent re-runs on that cadence. A daily portfolio re-evaluation is the example it gives. For stricter grading, edit the outcome rubric in `seed/outcomes/outcome-schema.json`, one of the shared workshop assets. Tightening that rubric makes the grader pickier when it evaluates the agent's work.